**Will a customer's access token keep working until it expires, even after we unlink?**

No. Unlinking a Linked billing connection (Claude Platform OAuth, beta) makes its OAuth tokens stop working, so you can remove them from your secret store.

Code that still tries to bill the customer receives `403 user_profile_billing_not_authorized`. If the request carries the customer's access token, it can come back as `401 authentication_error` instead, so a service that uses those tokens should expect either response.

New requests that bill the customer typically stop within about 10 seconds of the unlink. They resume only after the customer approves again and you exchange the code of that approval.